One server for every Azure tool built on the Model Context Protocol (MCP) is what a plugin in the Claude marketplace on claude.com claims to offer. The plugin making that claim is Azure MCP Server, whose listing states that all Azure MCP tools are contained in a single server.